The December 14, 2026 deadline concerns Claude API calls made from cloud sandboxes with `limited` networking in Claude Managed Agents (beta). The Claude API rejects some calls from these sandboxes, but before that date it accepts many of them. One that is accepted until then is a Messages API call that uses a key from a company's second Claude organization. Affected calls should be moved out of the sandbox before the date arrives so that they keep working.